**I'm new to this. What are the actual steps to launch a cloud coding task from the Claude app on my iPhone?**

Make sure GitHub is connected first, since starting a Claude Code cloud session (one that runs on cloud infrastructure instead of your computer) this way depends on it. After that, the steps are the same in the Claude app for iOS and for Android:

1. Go to the **Code** tab.
2. Choose the repository and the branch you want Claude to work on.
3. Describe the task, for example "fix the failing date-parsing test."
4. Submit it.

You also need to be signed in with a claude.ai account, because cloud sessions require one.